In a résumé builder, Claude passes the drafted document to a custom tool, and the developer wants the text to appear on screen while it is still being written. The change works on the first-party Claude API, yet the company's long-standing Haiku 4.5 deployment on Amazon Bedrock answers with a 400.

The feature is fine-grained tool streaming, which uses the `eager_input_streaming` field. It is GA on the Claude API, Claude Platform on AWS, Bedrock, Vertex AI and Microsoft Foundry, and Anthropic's docs list the field for all Bedrock models. Even so, older Bedrock deployments of Opus 4.5/4.6, Sonnet 4.0/4.5 and Haiku 4.5 have returned a 400 on it.

The developer should test the field against the exact Bedrock deployment before shipping, and omit `eager_input_streaming` for any deployment that rejects it.